Duplicate callbacks on rejoin can be avoided in a Zoom Video SDK Android app by removing listeners during cleanup. Cleanup also involves leaving or ending the session and releasing helper/client resources. Ahead of any deployment update, SDK version compatibility should be checked again. This guidance forms the cleanup and upgrade step of the Video SDK Android 5-Minute Preflight Runbook, a file of the partner-built Zoom plugin in Anthropic's `anthropics/knowledge-work-plugins` repository.